**When the Canva plugin for Claude checks a design against brand guidelines, what does it actually look at, and how are the results labeled?**

That work belongs to the Canva plugin's brand-check skill, which runs brand-kit compliance checks. It audits a design across five dimensions: color palette, typography, logo treatment, copy tone and overall consistency. Issues come back flagged with one of three labels, which are on-brand, off-brand and unverifiable. To start a check, you could use the example prompt from the plugin's marketplace listing, "Check this Canva design against my brand kit". The plugin must be connected to the Canva MCP server.